**The diagnostic report after a download fix**

The diagnostic report of Claude Desktop on third-party (3P) contains the errors that the app logged for the VM workspace bundle and Claude CLI binary downloads. It is the step to take when download messages remain after the network has been fixed. First, once the device can download from `downloads.claude.ai`, have the user restart Claude Desktop and retry every download that failed. Should the messages continue, generate the report from **Help → Troubleshooting → Generate Diagnostic Report**, review the files in the `.zip`, and send it to your Anthropic representative.